**Q: My Claude API federation code got its Entra token from `169.254.169.254` on a VM. I moved it to Azure Container Apps and it stopped working. Isn't that address available everywhere on Azure?**

It isn't. That address is the Azure Instance Metadata Service (IMDS), which is unreachable from App Service, Functions, and Container Apps. Those three platforms expose their local managed identity token endpoint through environment variables:

- Send the request to the URL held in `IDENTITY_ENDPOINT`.
- Set the `X-IDENTITY-HEADER` header to the value of `IDENTITY_HEADER`.
- Use `api-version=2019-08-01`.

The API version also differs from the `2018-02-01` used with IMDS, so update it along with the URL and header. The resulting Microsoft Entra ID token is still exchanged for an Anthropic access token through Workload Identity Federation.